At a news agency, editors ask Claude to look things up on the web from Claude Desktop on third-party (3P). Administrator Gareth set this up with Brave. Text results come back, but looking for pictures fails behind the office firewall.

Built-in web search runs through a built-in `websearch` server, and the perimeter firewall must allow the host of that server's search provider. Depending on the configuration, the host is `api.search.brave.com`, `api.tavily.com`, `api.exa.ai`, or the host of the `customUrl` that the administrator set. Gareth has already allowed `api.search.brave.com`, which explains why ordinary searches work.

Image search with Brave also needs `imgs.search.brave.com`. Gareth adds that hostname to the allowlist for HTTPS on port 443. If the agency later switches provider, he allows the new provider's host.